**Claude on Google Cloud is just Vertex, right? So for the "Anthropic managed" one I should use `AnthropicVertex` and plan around the Vertex feature gaps?**

No on both counts. Google operates Vertex AI, where Claude is now called "Claude Models on Google Cloud (Google managed)", and `AnthropicVertex` is the client for that offering. Claude Models on Google Cloud (Anthropic managed) is a different product, operated by Anthropic. Treat it as the Claude API apart from its documented platform exceptions, such as the absence of API keys and MCP tunnels. Vertex AI's feature limits don't apply to it. Request bodies, streaming, responses and model IDs such as `claude-opus-5-6` match the Claude API's. Its own clients, currently in beta, have `GoogleCloud` in the name (`googlecloud` in Go). In TypeScript:

```typescript
import { AnthropicGoogleCloud } from "@anthropic-ai/google-cloud-sdk";

const client = new AnthropicGoogleCloud();
```